**Failed messages or no model menu in Outlook**

If messages fail or the model menu does not appear in the Outlook add-in, and your connection runs through a third-party platform instead of a Claude account, consider model support. A model that works in Claude's Excel, PowerPoint, or Word add-in is not necessarily supported in Outlook. On third-party platforms, the set of supported models is smaller for Claude for Outlook than for those three.